Aisha administers Microsoft 365 at a university, where admin rights are switched on only when needed. She elevates her role, opens the Integrated apps page to roll out Claude for Excel, and the deployment fails even though her role appears active.

The cause is Microsoft Entra Privileged Identity Management (PIM), which her organization uses for admin roles. The Integrated apps page does not recognize roles activated through PIM, so deploying Claude for Excel from such an account fails. This is a known Microsoft issue with tracking ID 11126536. The workaround is to deploy from an admin account that has the required role assigned as permanently active rather than PIM-eligible. Staff are not blocked while Aisha arranges that account, because individual users can still install the add-in themselves from the "Claude for Microsoft 365" listing on Microsoft AppSource.